The Post-hoc Analyzer agent of the skill-creator plugin determines what made the winner of a blind comparison better by considering four possibilities. The winning skill may have had clearer instructions that led to better behavior, better scripts or tools that produced better output, more comprehensive examples that guided edge cases, or better error handling guidance. Its instructions add: "Be specific. Quote from skills/transcripts where relevant."